A support engineer is trying to understand how a command behaves, and she would like to type it by hand several times against the same stand-in server that the automated tests use.

She is working in anthropics/anthropic-cli, the GitHub repository for the `ant` Claude Platform CLI. Its tests run against a mock server set up from the OpenAPI spec, and most of the time `./scripts/test` manages that server itself. A contributor can also start the mock server on their own:

```sh
$ ./scripts/mock
```

The contributing guide gives running the CLI against the server manually as an example of why someone would do this. That matches her goal, so `./scripts/mock` is the script that she runs.